Claude Platform on AWS provides per-message effort in beta for the Messages API, letting a `role: "system"` message with `output_config.effort` change the effort level mid-conversation. Eight models are listed: Claude Fable 5.2, Claude Fable 5.1, Claude Opus 5.6, Claude Opus 5.5, Claude Opus 5, Claude Sonnet 5.6, Claude Sonnet 5.5 and Claude Haiku 5.5. Claude Mythos 5.2 and Claude Mythos 5.1 are not on this platform's list for the feature.